# Code review: a Message Batch results parser in Python

This function was submitted to process the `.jsonl` results file of a Claude API Message Batch. `requests` is the list of submitted requests, and `lines` holds the lines of the results file.

```python
import json

def find_timeouts(requests, lines):
    for request, line in zip(requests, lines):
        result = json.loads(line)["result"]
        if result["type"] == "errored":
            if result["error"]["message"] == "Request timeout":
                yield request
```

**Pairing by position.** `zip` assumes that the third result belongs to the third request. The Claude API does not guarantee that batch results follow request order, so this can yield the wrong request. Use `custom_id`, the string ID that the developer creates for each request. It must be unique for every request within the batch, which makes it a safe dictionary key.

**Wrong nesting level.** In an errored result, `error` is an `ErrorResponse` with three fields: `type` (the value `"error"`), a nested `error` object, and `request_id`, which is a string or null. The `type` and `message` that describe the failure sit in the nested object, one level deeper than this code looks.

**Matching on the message.** The nested `message` is a human-readable explanation, and its wording can change. The nested `type` gives the broad category of the error and is the field to compare.

The revised version takes a dictionary of requests keyed by `custom_id`:

```python
def find_timeouts(requests_by_id, lines):
    for line in lines:
        item = json.loads(line)
        result = item["result"]
        if result["type"] == "errored":
            if result["error"]["error"]["type"] == "timeout_error":
                yield requests_by_id[item["custom_id"]]
```